Omar leads operations at a software company. He wants a record of activity in the company's Claude account so he can piece together some recent changes, and he'd like a say in how long data is kept. He has been asking teammates what they remember and writing it down.

Audit logs and data retention controls address these needs, under two conditions. The first is the plan: requesting audit logs and managing data retention controls are permissions on the Claude Enterprise plan only, so they don't apply to a Team plan organization. The second is the role: only Owners and the Primary Owner hold them, while Admins and Users do not.

Omar's company is on Enterprise, but he is an Admin. He needs an Owner or the Primary Owner to request the logs and manage the retention controls.